**I'm about to have Claude for M365 rewrite thousands of formulas. Can I stop Excel from recalculating after every single one?**

Yes. Excel recalculates dependent formulas after every change, so pause calculation until Claude is done:

1. On the Formulas tab, select Calculation Options, Manual.
2. Ask Claude for M365 for the changes. It writes the formulas without a recalculation after each one.
3. Press F9 when Claude has finished.
4. Ask Claude to verify the formulas after that recalculation.
5. Select Calculation Options, Automatic to turn automatic calculation back on.

Formula results stay out of date in Manual mode until you press F9, so recalculate before checking any numbers. On the desktop, Manual applies to every open workbook. In Excel on the web, it covers only the current one.